Luis has two Claude accounts, one for his bike repair shop and one personal. He is on an inventory app's website and wants to register with the shop identity without inventing another password.

If the site supports Sign in with Claude, which is in beta and not offered by every app, he can do it there:

1. Click "Sign in with Claude" or "Continue with Claude" on the app's site.
2. Log in to Claude if asked.
3. Check the email address at the bottom of the approval page. If it shows his personal address, click "Switch account" to use the shop account.
4. Review what the app is asking for.
5. Click "Authorize."

Luis then returns to the inventory app, which may ask him to finish its own sign-up steps.